**Reviewing a plugin from marketplace to files**

A reviewer examining a Claude Enterprise plugin might retrieve a marketplace, look through the plugin's versions, download one version's files, and check its shares and installation settings. All of those steps are reads that a Compliance Access Key can perform, given the `read:compliance_org_data` scope and an enabled Compliance API. Plan request volume around the Admin API's rate limits, since the Compliance API's limits don't apply here. The endpoints belong to the Admin API's Plugins API.